"Where do I download AWS's signing keys?" asks a developer wiring an aquarium's exhibit Q&A kiosk backend to Claude. She expects to collect key material by hand so that her EC2 instance's identity tokens can be trusted.

She has nothing to collect. In Workload Identity Federation, a federation issuer is the Anthropic resource that registers where a workload's tokens come from. For AWS STS, that is the account's STS issuer URL, which exposes a public JWKS (JSON Web Key Set) endpoint. The issuer therefore uses discovery mode:

```json
{
  "name": "aws-sts",
  "issuer_url": "https://<uuid>.tokens.sts.global.api.aws",
  "jwks": { "type": "discovery" }
}
```

The `issuer_url` must be her own account's URL, shown under **IAM > Account settings** once outbound web identity federation is enabled. The same values apply whether she uses the Claude Console wizard or sends them to the Admin API.